**Q: No Claude Code telemetry is reaching my OpenTelemetry backend. A colleague said to hunt for "Anthropic telemetry" lines in the logs, since those show what's broken. Correct?**

Those are the wrong lines. Entries prefixed `[Anthropic telemetry]` describe Anthropic's separate operational telemetry and don't indicate a problem with your setup. Failures from the exporters that you configured show up as `[3P telemetry]` errors, where 3P means third-party. To see them, start Claude Code with a debug log file:

```bash
claude --debug-file <path>
```

Replace `<path>` with the location where Claude Code should write the log, then open that file and search it for `[3P telemetry]`.